Reading activities from the Compliance API's Activity Feed on Claude Platform depends on what the calling key is allowed to do. A developer preparing either a window-polling job or a cursor-driven reader should check the Compliance Access Key or Admin API key that the job will send, and confirm that it has the required scope, `read:compliance_activities`.